**Finance asked why our Claude Fable 5 bill shows tokens at $12.50 and $20 when input is supposed to be $10. Where do those come from?**

Those are prompt cache writes. Claude Fable 5 charges $12.50 per million tokens for a 5-minute cache write and $20 per million for a 1-hour cache write. Reading cached content back costs $1 per million tokens on this model.

The full set for Claude Fable 5, per million tokens:

| Item | Price |
| :-- | :-- |
| Input | $10 |
| Output | $50 |
| 5-minute cache write | $12.50 |
| 1-hour cache write | $20 |
| Cache read | $1 |

Requests sent through the Batch API get 50% off input and output, which brings those two to $5 and $25.